A trade journalist writing about AI that produces code inside a programmer's editor needs an on-record statement from someone who compared several models. Vladislav Tankov, AI Director at JetBrains, gave one in Anthropic's customer case study about the company's use of Claude in Amazon Bedrock. "Claude consistently outperformed other models in our coding applications," Tankov said. He also described a specific result: "When we implemented it for in-editor code generation, we achieved 100% syntactically correct code on multiple datasets—something we hadn't seen with any previous model." The journalist should report the claim with its limits intact. The 100% figure refers to syntactic correctness, it applies to in-editor code generation on multiple datasets, and it is Tankov's account of JetBrains' own experience.